**Q: We're moving our Foundry integration from API keys to Entra ID tokens. Do I need to update the hostname and path in our config too?**

No, the address stays as it is. Claude in Microsoft Foundry uses one endpoint format for both API key authentication and Microsoft Entra ID authentication:

```
https://{resource}.services.ai.azure.com/anthropic/v1/*
```

The `{resource}` placeholder is the name of your Foundry resource, the Azure object that holds your security and billing configuration. With a resource named `example-resource`, requests go to paths under `https://example-resource.services.ai.azure.com/anthropic/v1/`. What changes in your migration is the credential you send, and the URL you already have configured keeps working for either method.